# Exercises: listing memories with `path_prefix` and `depth`

A memory store in Claude Managed Agents (beta) holds text documents called memories, each addressed by a path. You can work on a store through the API with no session involved, for example to seed it in advance, build a review workflow, or repair bad entries. Listing is the usual starting point. In Python, with `client` and `store` already defined:

```python
page = client.beta.memory_stores.memories.list(
    store.id,
    path_prefix="/",
)
for item in page.data:
    print(item.type, item.path)
```

Code that sets beta headers explicitly sends `agent-memory-2026-07-22` on this call, or `managed-agents-2026-04-01` on Amazon Bedrock, and never both.

Assume the store contains:

```
/notes/todo.md
/notes/drafts/intro.md
/notes-archive/todo.md
```

**1. Does `path_prefix="/notes/"` return `/notes-archive/todo.md`?**
No. The prefix matches whole path segments, so `notes-archive` counts as a different directory. `/notes/todo.md` is returned.

**2. Is `path_prefix="/notes"` a valid way to write it?**
No. The value must end with `/`.

**3. With `path_prefix="/notes/"` and no `depth`, is `/notes/drafts/intro.md` included?**
Yes. Omitting `depth` lists the entire subtree below the prefix, and passing `0` does the same.

**4. How do you see only the first level of `/notes/`?**
Pass `1` for `depth`, which limits the list to immediate children. `/notes/drafts/intro.md` lies a level deeper.

**5. What does `depth=2` do?**
It produces a `400` error. The only accepted values are `0` and `1`.

**6. Who decides the order of the results?**
The server does, and the order is stable.